The **Usage** and **Cost** pages in the Claude Console both count Claude Managed Agents (beta) sessions in the organization totals they display. Their addresses are `platform.claude.com/spending/api-usage` and `platform.claude.com/spending/cost`. On the **Usage** page, choosing **Agent** in the **Group by** control breaks token usage out per agent, which shows how many tokens each agent accounts for.